Pause length is what to check when picking a prompt cache strategy for Claude Fable 5.1 or Claude Fable 5.2. Waits that stretch toward an hour, with few going over, call for the 1-hour duration. On Fable 5.2 that setting won only with 45 minutes before every turn, saving about $0.12 USD across 5 bug reports. Waits measured in minutes favor the 5-minute cache held open by keep-alive requests, which on Fable 5.2 ran about 4.5% to 19% cheaper with a tenth of turns paused and with 6 minutes before each turn.